A finance lecturer is tired of student spreadsheets in which a changed tax assumption updates one page and leaves the rest stale. He is looking for a compact set of rules to show his class how formulas should be built.

The formula best practices in Task 2 (Financial Modeling) of the initiating-coverage skill, published in Anthropic's anthropics/financial-services repository, address that failure directly. All numbers should flow from assumptions, so that changing one assumption updates the entire model. The model has no circular references. Key cells use named ranges. Formulas stay simple and auditable, and complex calculations carry comments.

These are the rules the skill gives Claude when it builds an Excel model. The lecturer can turn the first into a classroom test: change a single assumption and see whether everything that depends on it moves.